**Q: Initiating-coverage skill, comps step: which valuation multiple does it lead with?**

For mature companies, typically EV/EBITDA, which is enterprise value divided by earnings before interest, taxes, depreciation and amortization. The instruction comes from the Task 3 (Valuation Analysis) reference of the initiating-coverage skill, part of the equity-research plugin in Anthropic's anthropics/financial-services GitHub repository. When Claude applies comparable-company multiples to the target company, the reference tells it to choose one primary multiple first: "Choose primary multiple (typically EV/EBITDA for mature companies)". The word "typically" makes EV/EBITDA the usual choice and not a fixed rule. The same reference's quality checklist pairs EV/EBITDA with mature companies and EV/Revenue with high-growth companies.